**`'streamingTransporter'` in the Claude API PHP SDK**

`'streamingTransporter'` is the `requestOptions:` key that sets a per-request timeout on `createStream()` in the Claude API PHP SDK. The `'transporter'` key is ignored there. Its value is a Guzzle client, which needs `'stream' => true` beside the timeout. Without that flag, nothing arrives until the whole response has, and the timeout limits the whole stream instead of only the wait for it to start.

```php
use GuzzleHttp\Client as GuzzleClient;

// the value for requestOptions: on createStream()
$requestOptions = [
    'streamingTransporter' => new GuzzleClient(['timeout' => 5.0, 'stream' => true]),
];
```